**Q: A teammate's file starts with `import Anthropic from "@anthropic-ai/sdk";` and my checkout can't resolve that module. What am I missing?**

You need to install the Claude API TypeScript SDK. It is published on npm as `@anthropic-ai/sdk`, the same name that appears in your teammate's import line. Add it to the project with:

```bash
npm install @anthropic-ai/sdk
```

After installation, the import gives you the `Anthropic` class, which you use to build the client that sends requests to the Claude API:

```typescript
import Anthropic from "@anthropic-ai/sdk";

const client = new Anthropic();
```

Keep the full scoped name, including the `@anthropic-ai/` part, in both the install command and the import.